CAISey is intended for financial advisors who are users of the CAIS platform. Its Claude marketplace listing says that it helps these advisors quickly evaluate and compare the alternative investment products available on the CAIS platform. The information that CAISey uses for this is in plain language and is drawn from materials that asset managers have made available.